**Signing secret: which Inference hooks requests are signed**

The signing secret determines whether Anthropic signs its calls to an AI security server, the verdict service in Inference hooks (Claude Enterprise only). From the time an organization has one, all requests are signed, the connection test among them, because setup generates the secret before the first test. Enabling the feature requires a secret, so unsigned requests should be rejected. One group differs: organizations that enabled Inference hooks before the requirement existed get unsigned requests until their administrator generates a secret. Their servers accept these only until the administrator confirms it exists.